Prediction is often better served by an ML model than by an agent, and optimization by an OR (operations research) solver. Fully deterministic workflows often call for plain code, while a one-pass classification or summarization task can be handled by a single API call. Where an existing Claude product already does the job, it is the suggested starting point. Ruling out these alternatives before an agent is scoped is part of the prioritization phase in the playbook of Anthropic's forward deployed engineering team.